**Customer-held bucket and key (Enterprise Frontier Safeguards)**

A customer-held bucket and key is an Enterprise Frontier Safeguards (EFS) arrangement on Claude Platform in which a platform's customer supplies the storage. Its setup covers three parts. The first is the customer's storage bucket, which the Admin API calls External Storage. The second is the customer's key. The third is a linked workspace, meaning a workspace tied to one customer's user profile. When the customer uses a key, the workspace must receive no request, not even a test request, until that key is attached.